auxi is a plugin listed in the Claude marketplace. It connects Claude to the PowerPoint presentation a user currently has open, and it does this through the auxi add-in for PowerPoint. According to its listing, the plugin covers three kinds of work: checking a deck for brand compliance, inserting bios, tombstones and library slides, and generating new slides. Claude carries out these tasks directly in the open presentation.